**Decision guide: which Anthropic Privacy Policy changes depend on your choices in Claude?**

Several changes that Anthropic made to its Privacy Policy in late 2025 and early 2026 were tied to something a user chooses to do. The questions below match each choice to its change. The first four come from the changes announced for September 28, 2025, whose effective date was later moved to October 8, 2025.

**Do you use Claude Free, Pro, or Max, or Claude Code with one of those accounts?** These are the consumer products that the model training change named. Anthropic stated that it may use chats and coding sessions from these users to improve Claude, if the user chooses to allow it.

**Have you allowed Anthropic to use your data to improve Claude?** If so, the update set a retention period of 5 years for that data.

**Do you send feedback?** Feedback shared with Anthropic, for example through the thumbs up/down button, came under the same 5-year retention period.

**Do you share your location with Claude?** Device location is part of "Technical Information", which the update added to Section 10 (Legal Bases for Processing). Anthropic said that when you choose to share your location, it uses the information to help pull relevant results for your query, such as restaurant recommendations for a particular city.

**Do you integrate a third-party health application with Claude?** Effective January 12, 2026, the Privacy Policy added a link to a new Consumer Health Data Privacy Policy. Two conditions define who it applies to: the user is in a US state with consumer health data laws, and the user chooses to integrate third-party health applications with Claude.